**Interview question with a model answer: "Our Claude API bill doubled. What do you do first?"**

*A weak answer* recites savings techniques: add caching, batch everything, switch models. It skips the diagnosis, and the shape of the workload is what determines which of those levers pay.

*A strong answer* profiles first and might run as follows.

"I'd find out where the tokens go, by measurement if access allows. The Usage and Cost Analytics API gives real numbers, and querying it spends no tokens, since it reads reports and never calls a model. It does need a credential, and the right kind varies with organization type and platform. An individual account has none, in which case I'd estimate from the request-building code.

"A measured profile settles four things directly: the true cache hit rate, how much traffic already runs on the batch tier, how input compares with output, and which models, keys and workspaces hold the spend. In a Claude Enterprise organization I'd lose the batch, key and workspace answers."

*Follow-up: "We call Claude through Vertex AI."*

"Then I wouldn't assume coverage. Anthropic's page for this API doesn't list Amazon Bedrock, Vertex AI or Microsoft Foundry traffic. I'd ask whether your traffic shows up in an organization whose reports we hold a credential for. If it doesn't, I'd build the profile from the `usage` objects your application logs, or from the platform's own billing view."

*Follow-up: "How much time would you invest?"*

"An amount proportional to what this project spends. The organization-wide blend may be dominated by other work, so it shouldn't set the effort."